Task budgets on Claude Opus 4.7 counted four kinds of tokens across a full agentic loop: thinking, tool calls, tool results, and output. The feature launched in beta on April 16, 2026 and required the `task-budgets-2026-03-13` beta header. The budget was advisory. Claude Opus 4.7 saw a running countdown and used it to prioritize work and to finish gracefully as the budget was consumed.